No style guide exists at a small auction house whose developer wants an agent to write catalogue entries for each sale. Lacking written standards, the developer is tempted to skip graded review and start the agent with a plain chat message.

A catalogue is a single deliverable, which suits an outcome in Claude Managed Agents (beta, `managed-agents-2026-04-01`): a `user.define_outcome` event states the task, and a grader scores each iteration against a required `rubric`. A missing rubric is no reason to drop the outcome, since there are two ways to get one.

If a known-good artifact exists, such as last spring's best catalogue, have Claude analyze it and turn that analysis into criteria. Otherwise, draft a starter rubric from the task description, mark it in a comment as something to tune, and refine it. Either way, each criterion should be explicit and gradeable.